Priya, a recruiter, wants help sorting two hundred unread candidate emails before lunch. She has installed Claude for Outlook, the add-in that brings Claude into the Outlook inbox and calendar on Pro, Max, Team, and Enterprise plans, but its setup screen says "Couldn't connect to Microsoft Graph".

Microsoft Graph is the service through which the add-in reads mail and calendar data. The message has two possible meanings: access to her mailbox has not been approved yet, or sign-in failed for some other reason.

Her first step is to select Retry. If a Microsoft sign-in window opens, she completes the sign-in there. Should that window say "Need admin approval", her Microsoft 365 administrator has to approve access for the organization by granting Microsoft Graph consent, a one-time approval that covers the whole tenant.